# Design Note: A Uniform Activity Log for Agent SDK Tool Results

**Goal.** A Python application using the Claude Agent SDK should write one log line per result from `WebFetch`, `WebSearch`, and `TaskUpdate`. The three output dicts do not share conventions, so the logger normalizes them.

**Timing.** `WebFetch` reports `durationMs`, the milliseconds taken to fetch and process the content. `WebSearch` reports `durationSeconds`, a float in seconds. The log converts both to milliseconds.

**Outcome.** A `WebFetch` result carries the HTTP status as `code` and `codeText`, along with `url`, the content size in `bytes`, and `result`, which is the answer to the prompt or the page text. A `TaskUpdate` result carries a boolean `success`, an `error` string or None, the `taskId`, the changed field names in `updatedFields`, and `statusChange`, a `{"from": str, "to": str}` dict that may be None. `TaskUpdate` is on by default only for Claude Opus 4.7, Claude Sonnet 4.6, Claude Haiku 4.5, and earlier models (Claude Code v2.1.268 and later).

**Search hits.** Alongside `query`, `WebSearch` returns `results`, whose items are either strings or dicts with a `tool_use_id` and a `content` list of `title` and `url` pairs. The logger checks each item's type.

```python
def log_line(tool, out):
    if tool == "WebFetch":
        return f"{out['url']} {out['code']} {out['codeText']} {out['bytes']}B {out['durationMs']}ms"
    if tool == "WebSearch":
        urls = [c["url"] for r in out["results"]
                if isinstance(r, dict) for c in r["content"]]
        return f"{out['query']}: {len(urls)} links {out['durationSeconds'] * 1000:.0f}ms"
    if tool == "TaskUpdate":
        if not out["success"]:
            return f"{out['taskId']} failed: {out.get('error')}"
        change = out.get("statusChange")
        move = f" {change['from']}->{change['to']}" if change else ""
        return f"{out['taskId']} {out['updatedFields']}{move}"
```